Request options, the last argument of a method call in the Anthropic TypeScript SDK, are the route for extra values on calls that would otherwise discard them: `DELETE` requests and calls with no query or body parameters of their own. Use `query` for query parameters, `body` for a request body, and `headers` to add headers. Note that `query` replaces the query parameters the method sends, and `body` replaces the entire body.

```typescript
await client.messages.batches.retrieve(id, {}, { query: { baz: "value" } });
```